**`CLAUDE_CODE_AUTO_MODE_SERVER` and Claude Desktop's setting**

`CLAUDE_CODE_AUTO_MODE_SERVER` is a Claude Code variable that can turn off the model provider's review of Auto mode actions. In Claude Desktop on an LLM gateway deployment, it ranks below the app's own setting: `inferenceGatewayAutoModeServerChecks` takes priority over the variable. An admin who wants server-side Auto mode checks off must set that key to `false`, even on devices where the variable is already `0`.